**Are vaults in Claude Managed Agents generally available on the newer models yet, and do they need their own header?**

Vaults, the Claude Managed Agents feature for registering third-party credentials once and referencing them by ID at session creation, are in beta on every model. Picking a newer model doesn't change that status.

The required beta header is the Managed Agents one:

```
managed-agents-2026-04-01
```

Beta headers are how you opt in to experimental features before they join the standard API, and `managed-agents-2026-04-01` is the only one listed as required for vaults. In the Python SDK, vault operations sit under the beta namespace, for example `client.beta.vaults.create(...)`.